**Q: Zoom Meeting SDK in Electron: what order do the steps go in?**

The `zoom-meeting-sdk-electron` skill, part of the partner-built Zoom plugin in Anthropic's knowledge-work-plugins repository, gives the lifecycle as five stages:

```
init -> auth -> join/start -> in-meeting -> cleanup
```

Initialization comes first and authentication follows it. Only after those two does the app join or start a meeting. The in-meeting stage comes next, and cleanup closes the sequence. The skill puts its Lifecycle Workflow document, `concepts/lifecycle-workflow.md`, first in its "Start Here" list. Two other documents in that list match individual stages: `examples/authentication-pattern.md` handles SDK JWT generation and auth callbacks, and `examples/join-meeting-pattern.md` covers the execution flow for starting or joining a meeting.